Thirty days of retention, or the beta Enterprise Frontier Safeguards (EFS) feature: a Claude Platform workspace needs one of these before your key can go on it. The 30-day option is named Standard data retention. EFS qualifies because Anthropic encrypts its Sealed Safety Data under your key before writing it to your bucket. No other workspace type is eligible for a customer-managed encryption key (CMEK).